**Q: As the person who signs off on our tooling, I'd like to know what testing Anthropic did before making auto mode the default in Claude Code. What was the bar, and how did they check it?**

The bar was whether auto mode, which screens each tool call with a classifier, is as safe as or safer than an average user clicking through permission prompts. Anthropic said in August 2026 that it had spent several months on that question, using four kinds of evidence: internal red-teaming, third-party red-teaming and prompt-injection evaluations, a controlled study with 1,053 paid testers, and analysis of real production sessions. By Anthropic's own report, auto mode matched or outperformed manual review on every measure it tested.